Jonas, a site reliability engineer at a newspaper, has been printing a Google token in one terminal and pasting it by hand into a curl command each time he relabels an agent session. He would like one command that fetches the credential by itself.

The example for Managed Agents Update Session (beta) on Google Cloud (Anthropic managed) does exactly this. It authenticates with a Google access token drawn from application default credentials, obtained inline through shell command substitution:

```bash
-H "Authorization: Bearer $(gcloud auth application-default print-access-token)"
```

The shell runs `gcloud auth application-default print-access-token` first and inserts its output after `Bearer`. The header has the same form as in the direct `api.anthropic.com` example, which uses `Authorization: Bearer $ANTHROPIC_API_KEY`, but here the value is a Google token instead of an Anthropic API key. The request goes to the `claude.googleapis.com` host.